Tenable Hexa AI offers a capability that its Claude Marketplace listing calls "Always-on risk reduction". Users set autonomous routines, and those routines execute critical exposure management tasks. They keep running even when the user's team is offline, which the listing presents as a way of staying ahead of threats.